Seconds after a certificate was removed from its tunnel, a moving company's quote assistant began failing on every request. The engineer suggests the quickest fix: have the Owner put the same certificate back.

This is how a Claude Enterprise MCP tunnel behaves when a certificate authority (CA) is revoked. Requests fail immediately on any install that still uses that CA. They keep failing until one of two things happens: an Owner adds the CA again, or the engineer who runs the tunnel stack replaces it.

Which route is open depends on the CA's key. A CA must never be added again if its key could be exposed. In this incident the key was on a drive that an outside vendor could read, so re-adding is ruled out and the CA has to be replaced. Exposed stored keys are also a reason to check when to respond to a compromise.